**Q: I heard Claude for Manufacturing doesn't search M3 for old quotes. Is that so, and does it skip anything else?**

That is so. The plugin's skills do not call three Infor M3 transactions:

```
MMS200MI_GetItmPrice
OIS100MI_SearchQuotation
OIS100MI_SearchLine_LimitedOutput
```

Because `OIS100MI_SearchQuotation` is not called, quote history comes from prior quotes in documents only. With `OIS100MI_SearchLine_LimitedOutput` left out, customer order lines are not found by search, so they come from delivery lines (`MWS411MI_LstDelLnByOrd`) and the material plan. Skipping `MMS200MI_GetItmPrice` means standard cost is not available from M3. In each case the skill is told to state in its output which input fell back and why.